Nobody is connected to a session that a cron schedule launches, which matters when the agent makes a tool call needing approval. Left unanswered, the run waits indefinitely. In Claude Managed Agents scheduled deployments (beta header `managed-agents-2026-04-01`), this concerns calls under `auto` with no determination and calls under `always_ask`, which MCP uses by default. The answer should come from a handler for the `session.status_idled` webhook. With async tools on, that event may never arrive for such a call, so also list events for sessions in the `running` state.